# How to Check a Material Contracts Schedule Before Delivery

These steps follow the cross-check and the delivery warning in the material-contract-schedule skill, part of the corporate-legal plugin in anthropics/claude-for-legal. The schedule supports a rep (representation) in the purchase agreement of the form "Schedule 3.X lists all Material Contracts." A prong is one of the tests in the agreement's definition of Material Contract, such as a dollar-value threshold or a change-of-control provision.

1. **Look for omissions.** Confirm that each contract that met a prong appears on the schedule. The skill calls this completeness.

2. **Look for extras.** Confirm that nothing is listed that fails to meet a prong. The skill's rule is no over-disclosure, and it gives the reason in a short phrase: "it's a rep, not a data dump."

3. **Compare against the other reps.** The schedule has to be consistent with them. In the skill's own example, a contract on Schedule 3.X that creates a lien should also be listed on the liens schedule.

4. **Verify the document references.** Every entry needs a VDR (virtual data room) cite, so that buyer's counsel can find the underlying document.

5. **Remove internal annotations.** According to the skill, the schedule is a deal document once it is delivered as an exhibit to the executed purchase agreement, and at that point it is not privileged. Internal notes should be stripped out before delivery.

Steps 1 through 4 are the skill's four cross-check items. Step 5 comes from the privilege warning attached to Step 5 of the skill's workflow.